While configuring a news-digest agent, a developer wants to switch off page reading for one variant and narrow searches to certain publishers for another. She looks through the container's network settings for those options and finds only host and package controls.

Claude Managed Agents keeps these settings with the tools. For `web_search` and `web_fetch`, three settings go on the tool's `configs` entry in the agent toolset: `enabled`, where `enabled: false` turns the tool off; `allowed_domains`, which lists the sites the job needs; and `blocked_domains`, which shuts some sites out.

The environment, which is the template for the session's container, holds a different group in its `networking` block: `type`, `allowed_hosts`, `allow_package_managers` and `allow_mcp_servers`. Under `limited` networking, `allowed_hosts` also applies to both web tools, so she lists the publishers there as well as in `allowed_domains` on the tool's `configs` entry.